`client.files().upload(...)` sends a file to the Claude Files API from the Anthropic Java SDK (2.56.0 or later, no beta header). It takes a `FileUploadParams` object built with the file to upload, and it returns a `FileMetadata` object. Calling `id()` on that result gives the ID of the uploaded file.

```java
import com.anthropic.models.files.FileMetadata;
import com.anthropic.models.files.FileUploadParams;
import java.nio.file.Paths;

FileMetadata meta = client.files().upload(
    FileUploadParams.builder()
        .file(Paths.get("/path/to/doc.pdf"))
        .build());
```